**Zoom Team Chat apps: testing versus production**

According to the Team Chat troubleshooting guide in the partner-built Zoom plugin (anthropics/knowledge-work-plugins), some requirements differ between testing an app and running it in production.

| Question | Testing | Production |
|---|---|---|
| How do users get to install it? | Local Test → Generate Authorization URL, shared with the team | Submit for Zoom review, then publish |
| What does "Users can't install the app" suggest? | The app is not in Local Test | The app is not published |

Production brings problems that a local run may not show. The guide lists four common causes for an app that works locally but not in production:

- **Missing environment variables.** Running `echo` on `$ZOOM_CLIENT_ID`, `$ZOOM_CLIENT_SECRET` and `$ZOOM_BOT_JID` shows whether they are set.
- **HTTP instead of HTTPS.** Production must use HTTPS, since Zoom rejects HTTP endpoints.
- **Port binding.** The server should read its port from the environment:

```javascript
const PORT = process.env.PORT || 4000;
```

- **The wrong `.env` file.** Credentials may exist while a different file is the one being loaded.

A separate symptom, "App not appearing in Team Chat", has its own cause: the Team Chat surface isn't enabled for the app. The fix is made in Zoom Marketplace under Your App → Features → Surface. There the developer checks **Team Chat**, configures the Home URL and the Domain Allow List, and saves the changes.